A communications officer at a city museum has a stack of drafts from curators: an exhibition article, two headlines, an email to members and a social post. Each reads in a different tone, and all of them need to sound like the museum.

Matching tone to an organization's rules is the job of `brand-voice`, a skill included in the Agility CMS plugin for Claude. The skill writes or reviews copy so that it matches an organization's brand voice and guidelines. The kinds of copy it covers are website copy, articles, headlines, calls to action, meta descriptions, emails and social posts, so every draft on her desk falls within its range. Because `brand-voice` both writes and reviews, she can ask Claude to check the curators' drafts against the museum's guidelines, or to write a missing piece, such as a meta description for the exhibition page.